Rolling out internal tooling for an insurance claims team, an engineer tries to add a long batch of plugins to a Claude Tag Bundle in one call, and the call fails with `503`.

For this case in the Claude Tag API, a beta available only to Claude Enterprise organizations (header `anthropic-beta: experimental-claude-tag-2026-10-21`), the remedy is to split the addition into several requests. One detail decides whether the split works: each plugins request replaces the Bundle's whole plugin list. Sending separate slices one after another would leave only the last slice in place.

The engineer reads the list again after the failure to see what was stored. Each following request then carries the current list plus a few more plugins, so the list grows until all the wanted plugins are on it.